The work id in the queue that `cma-dispatcher` (anthropics/anthropic-cli) polls is the session id. When a message arrives for a session whose worker has exited, the CMA API queues the item again. Once the pod's `worker` container is gone, the dispatcher therefore hands off the same id afresh, and that handoff resumes the session's suspended Sandbox.